`_build_options()` is a Python function in `_shared/agent_base.py` of Anthropic's Agent SDK workshop (`anthropics/agent-sdk-workshop`). It takes the settings from a breakout's `config.py` and produces the `ClaudeAgentOptions` that go to the SDK. The function follows the same pattern as `build_options()` in `01-guided-demo/agent.py`, the workshop's guided demo. Comparing the two side by side shows how the breakouts' assemble-from-components version generalizes the demo's flip-a-switch version.

```
config.py → _shared/agent_base.py:_build_options() → ClaudeAgentOptions → SDK
```